**I want my lead-and-helpers team to finish faster. What wording does Anthropic's multi-agent latency example actually use?**

The Python notebook "Multi-agent teams under latency pressure and budgets" in the Claude Cookbook uses one sentence, stored as `TIME_MATTERS`:

```python
TIME_MATTERS = (
    "\n\nTime matters here: do not spend time that can be avoided, and the earlier a correct "
    "result is obtained, the better."
)
```

With `latency_pressure=True`, it is appended once to the lead agent's task and to every helper's brief, and each agent also sees an elapsed-time line such as `[elapsed 252s]` before every turn. The authors experimented with a number of phrases and believe this one gives an acceptable balance between latency and quality. The default model is `claude-fable-5-1`. Claude Opus 5 and earlier models have not been fully tested, so expect the effect to vary there.